# How to Turn On Text Message Codes for Your Claude Account

Two-step verification makes Claude ask for a six-digit texted code after you sign in with email, Google, or Apple. These steps apply to Free, Pro, Max, Ultra, and Team plans, unless you're in an Enterprise plan organization or your organization requires single sign-on (SSO).

## Before you start

- Pick a mobile number from a supported location that can receive text messages. Landlines and numbers made with a calling app won't work.
- Use a number you expect to keep. Without texts at that number you can't sign in, and Support can't turn two-step verification off for you.
- Open a web browser, which is the only place the feature can be turned on.

## Steps

1. Sign in at claude.ai.
2. Click your profile icon in the bottom-left corner and go to Settings > Account.
3. Find the Two-step verification section and click "Set up" beside Text message codes.
4. Type your phone number and click "Text me a code."
5. Enter the six-digit code and click "Confirm."

A message beginning "Two-step verification is on" tells you that setup worked.

## If something interrupts setup

**No text arrives.** Read the number displayed above the code box. If it's wrong, click "Use a different number" and type it again.

**You see "For your security, sign in again to change this setting."** Claude lets you set up, change, or turn off two-step verification only shortly after signing in. Log out, sign back in, and go directly to Settings > Account. Take care if the feature is already on: getting back in then takes a texted code, so don't log out or click "Sign in again" when your number can't receive texts.